# FAQ: Twelve-Month and Stretch Goals of the MCP Governance Working Group

**What must the Model Context Protocol (MCP) Governance Working Group (WG) achieve in twelve months?**
Its charter sets four criteria for the twelve-month horizon, stated as 2027 Q4 on the assumption of charter approval in November 2026. They cover publishing, mentorship, advisory input and meeting regularity.

**How many "State of MCP Community" posts are expected by then?**
The second post must be published by the twelve-month mark.

**How is mentorship measured?**
The onboarding and mentorship culture must have produced at least 3 tier-promotion mentions that cite the WG's work. The tiers are those of the MCP contributor ladder.

**What shows that the group's advisory role is in use?**
The WG's advisory inputs to Core Maintainers must be documented in at least 1 contested governance decision. When the WG surfaces community concerns to Core Maintainers, it does so in a non-binding capacity.

**Does a cancelled meeting count against the group?**
The criterion is that no session was cancelled for lack of an agenda in the preceding 6 months. A documented cadence change is the accepted alternative.

**Is the Code of Conduct trend report required?**
No. It is a stretch goal, which is tracked but not needed for "success". The goal is to receive an aggregated, anonymised Code of Conduct trend report from the formalised handling body, and for that report to inform policy revision.

**Are these targets fixed?**
They are deliberately conservative for a v0.1 charter and may change as the group coalesces. Revisions to the criteria, like all amendments, appear in the charter's Changelog.